**Questions and answers: the Intuit Accountant Suite listing in the Claude marketplace**

*Which reports can the Intuit Accountant Suite plugin run in Claude?*
The listing gives P&L, balance sheet, and A/R and A/P aging as examples, introducing them with the words "run reports like." A P&L is a profit and loss statement. A balance sheet shows assets, liabilities and equity. A/R aging covers accounts receivable, and A/P aging covers accounts payable, each sorted by how long the amounts have gone unpaid.

*Can someone start without an Intuit Accountant Suite account?*
An account can be created for the purpose. The listing asks, "Don't have an Intuit Accountant Suite account?" and answers, "Create a free account to get started."

*Is this the plugin for a person running a small business?*
The listing points that person to a different product. Anyone running a small business is told to use Intuit QuickBooks instead. Intuit Accountant Suite is described in terms of client books and firm permissions, which it brings into Claude.

*Who decides which actions require sign-off, and is the work recorded?*
The user decides. In the listing's words, "You choose which actions need your approval, with a full audit log of completed work." An audit log is a reviewable record of what was done.